**My `values.yaml` for the MCP tunnel chart still says `setupTokenSecret: tunnel-setup`, but we went with our own CA. What changes?**

First make sure an Owner has added your certificate authority (CA) to the Claude Enterprise MCP tunnel with you. Then swap the whole `certificates` block in `values.yaml` for this, which gives the CA to the stack's setup component:

```yaml
certificates:
  caSecret: tunnel-ca
```

The `tunnel-ca` Secret holds both CA files. Create it from the directory containing the `ca.crt` and `ca.key` you want to deploy:

```bash
kubectl -n mcp-tunnel create secret generic tunnel-ca \
  --from-file=ca.crt --from-file=ca.key
```

Replace `mcp-tunnel` with your install name if you chose a different one. Anyone who can read that namespace's Secrets can read the CA key. Afterward, move `ca.key` to your secrets manager, or delete your working copy if the CA was reused.